The spreadsheet template that a telehealth scheduling team's manager drew up has one row per engineer per day and six empty columns. She wants to know how often each person works with Claude Code, how much code results, whether its tool use gets accepted, and roughly what it costs. The team's organization is on the Claude Platform.

The Claude Code Analytics API, part of the Admin API, supplies daily metrics for each user that match those columns:

- sessions
- lines of code
- commits
- pull requests
- tool acceptance
- estimated cost by model

The last column is an estimate, broken down by model, so its header should say so. A developer can fill the sheet by calling `https://api.anthropic.com/v1/organizations/usage_report/claude_code` with a Console Admin API key created by an organization admin.